The prompt-round cap in an eval-driven cost-reduction search for a Claude app is about 3-4 rounds per model. A round is one cycle of editing the prompt and measuring the variant on the eval. The cap is counted for each model, not once for the whole search. It works alongside an earlier exit: rounds also end when two consecutive variants fail to beat the best configuration so far by more than the eval's noise band.